Oscar runs Claude Code on a schedule to tidy a backlog through a connected MCP server. He worries about two kinds of interruptions: Claude pausing to ask him a clarifying question, and the server requesting extra input while he is away.

Passing `--permission-prompts none` to `claude -p` handles both. Claude Code removes tools that need an answer from a person, such as `AskUserQuestion`, so they aren't available during the run. It also cancels MCP elicitation requests, which are requests for input coming from an MCP server, unless an `Elicitation` hook answers them.

```bash
claude -p "Close duplicate items in the backlog" --permission-prompts none
```

If Oscar's server depends on getting a reply to its elicitation requests, he needs to configure an `Elicitation` hook to supply it. Otherwise those requests are cancelled.